A developer at an appliance maker runs a support chatbot on Microsoft Foundry. Every conversation draws on the same dishwasher manual, and she would like to upload that PDF once and point to it afterward, without packing the whole file into each request.

The Files API is the fit for a PDF used repeatedly: the file is uploaded, receives a `file_id`, and a `document` content block in a Messages API request refers to it by that identifier. This keeps request payloads small.

One condition applies on her platform. Claude's PDF support is stable on Microsoft Foundry, but document sources that use a `file_id` need a Hosted on Anthropic deployment. Her first step is therefore to confirm which kind of deployment the chatbot uses, and to rely on `file_id` references only if it is Hosted on Anthropic.